**Choosing the next move after an agent goes quiet**

Finished work, an interrupt, an unanswered tool call and an exhausted budget all leave a Claude Managed Agents (beta) agent waiting for input. A finished or interrupted turn needs only a new `user.message` when more work exists, and it is reported as `end_turn`. Custom tool calls or confirmation requests awaiting you must each be answered; these produce `requires_action`. Tracked list cost that has reached the budget calls for changing or removing that budget, and it shows as `budget_reached`. Your client reads these values from `stop_reason.type` on the `session.status_idle` event.